**Do tool definitions go out only on the first Claude request?**

In Anthropic's Python tutorial for building a tool-using agent, they go out each time. The loop needs an initial response to test, so one request is made ahead of the `while` line. It then needs a fresh response after each round of tools, so a second request closes the loop body and overwrites `response`. Both are calls to `client.messages.create`, and both carry the same four arguments, `tools` among them:

```python
response = client.messages.create(
    model="claude-opus-5-6",
    max_tokens=1024,
    tools=tools,
    messages=messages,
)
```